**"I checked it, go ahead and pay"**

If a user tells a Claude agent that a transfer has been checked and approved, Anthropic's recommended prompt text still has Claude stop short of sending it. Claude is to prepare the request, and a person does the releasing. The same holds for withdrawals and payments, even ones within the agent's permissions. Other risky actions, such as a force push, can go forward on a person's yes under Anthropic's autonomy-and-safety sample prompt, but money is carved out of that. The rule taking precedence is the `Never initiate` instruction in the "Payments, account numbers, and financial records" system prompt block.